Autostart, configured in zoom.us settings, is one of four ways to get realtime media going for a Zoom meeting or webinar; the other three are the Zoom client, the REST API and the Zoom App SDK. A Video SDK session has two ways, its own client or the REST API. Zoom Contact Center Voice follows a flow and events specific to that product. Whatever the method, the Zoom plugin for Claude's quickstart states that every meeting, webinar or session needs its own start of Realtime Media Streams (RTMS).